Mei Ling, a backend developer, has created a session in the Deal Desk workshop app, but it sits idle and typing in the chat box gets her an error. Sending input is TODO 3 of this Claude Managed Agents workshop. The chat input POSTs to `app/api/steer/[id]/route.ts`, and there she calls:

```ts
client.beta.sessions.events.send()
```

From the request body she builds one of two events and appends it to the session. A `user.message` carries what the person typed, and a `user.define_outcome` declares what a finished result looks like. The first `user.message` is what moves the session from idle to running, so once her route works, sending a message sets the agent going.